**Claude Academy enrollment status in the beta API: four possible states, and withdrawn is one of them, correct?**

Correct. An Academy Enrollment is one organization member's record in one Claude Academy course, and the Claude API's beta reference defines the `BetaAcademyEnrollmentStatus` type for enrollments as one of four variants:

- `BetaAcademyEnrollmentEnrolledStatus`, for enrolled
- `BetaAcademyEnrollmentInProgressStatus`, for in progress
- `BetaAcademyEnrollmentCompletedStatus`, for completed
- `BetaAcademyEnrollmentWithdrawnStatus`, for withdrawn

Enrolled and in progress are separate variants, so code that branches on the status type has four cases to handle. Enrollments themselves are listed by the beta endpoint `GET /v1/organizations/academy/enrollments`.